To have `claude-opus-5-6` answer a question about LLMs in the context of an earlier greeting, a Python program places the greeting, the reply and the question in one request.

```python
message = anthropic.Anthropic().messages.create(
    model="claude-opus-5-6",
    max_tokens=1024,
    messages=[
        {"role": "user", "content": "Hello, Claude"},
        {"role": "assistant", "content": "Hello!"},
        {"role": "user", "content": "Can you describe LLMs to me?"},
    ],
)
```

Three turns are sent here: `user`, then `assistant`, then `user` again. This is a multi-turn Messages API request, made with the Anthropic Python SDK's `messages.create` method, and the conversation lives in its `messages` argument.